A backend team keeps a JSON file describing its MCP setup (MCP is an open standard that Claude Code supports). Lucia, who owns the team's automation, wants the Claude runs triggered from GitHub issues to load that file, and she isn't sure where the workflow should be told about it.

The place is the `claude_args` input of the Claude Code GitHub Action, the action that runs Claude Code inside GitHub workflows. That input accepts Claude Code CLI arguments, and the `--mcp-config` argument takes the path to an MCP configuration:

```yaml
- uses: anthropics/claude-code-action@v1
  with:
    claude_args: "--mcp-config /path/to/config.json"
```

Lucia replaces `/path/to/config.json` with the location of her team's file. Other arguments, such as `--max-turns 5`, can share the same string.